A meal-kit company uses a third-party recipe-adaptation tool and stores the conversation records in its own bucket. Its product manager wants to read those records to learn how the tool instructs Claude and what format it demands, and asks the tool's developer where to find that.

It won't be there. The records are Transcripts from Enterprise Frontier Safeguards (EFS). On Claude Platform, the Transcripts of a customer that holds its own bucket leave out four parts of the platform's requests:

- The system prompt
- Tool definitions
- MCP server definitions
- Output schemas

For the recipe tool, that covers the instructions about substitutions, the definition of its ingredient-lookup tool, any MCP server definitions, and the schema for the finished recipe card. The omission is one of the things a platform tells its customer after creating the linked workspace, so the developer adds it to the onboarding message.